Ahead of a trade fair, the organiser's developer must produce a current blurb for each of 4,000 exhibitors. His script loops through them one request at a time, letting Claude check each company online, and the printer's deadline is Friday.

The Message Batches API accepts Claude's web search tool, so the whole job can be submitted as a batch. Web search calls in a batch are priced the same as those in regular Messages API requests, which on the Claude API is $10 USD per 1,000 searches plus token costs.

Timing needs some slack. The Batches API throttles web search requests for each organization to protect shared capacity, so a large batch with many searches might take longer to complete. He should submit early in the week. The Rate limits page in the Claude Console shows his organization's web search rate limit.